An investigative reporter has been handed a single blockchain address. He wants to learn what it holds, whether it has made or lost money, whom it deals with most, and where its first funds came from.

Wallet analysis in the Nansen plugin for Claude addresses each of these questions. The plugin shows a full portfolio, including DeFi (decentralized finance) and perp (perpetual contract) positions. It reports realized and unrealized PnL, which stands for profit and loss. It lists the wallet's top counterparties, and it surfaces related addresses such as first funders and deployers. The reporter signs in with a Nansen account and asks Claude about the wallet; Claude answers with live Nansen onchain data. Among the plugin's read-only data tools are `address_portfolio`, `wallet_pnl_summary`, `address_counterparties` and `address_related_addresses`, all of which use Nansen API credits.